**Q: I'm on a personal Max plan with no admin above me, yet Claude Code says `/bug` is "disabled by your organization's policy." Surely that message is only for companies?**

It can appear on every plan, including Pro and Max. An organization policy is one cause, and the other is that the feedback service refused a report you sent earlier, for example with:

```text
Couldn't send feedback: Feedback has not been enabled for your organization.
```

After such a refusal, `/feedback` and `/bug` can answer with the "disabled by your organization's policy" message. That lasts seven days, counted from the refusal, on the machine you sent the report from. Once the seven days have passed, send a report again to see whether the service still refuses it. Before Claude Code v2.1.319, a refusal didn't produce this message.